**Q: Our machines already have MDM-managed settings. Which session types need `parentSettingsBehavior: "merge"` with a Claude apps gateway? Some devs use the Code tab over SSH.**

On a machine with client-side managed settings, the answer depends on the session type. Set the opt-in for Cowork sessions and for Claude Desktop Code tab sessions under a gateway `cli` policy. For a Code tab session over SSH, it goes on the remote host. Sessions that developers sign in to through `/login` don't need it, since each one fetches its policy from the gateway. The key lets Claude Code merge parent settings, meaning the settings Claude Desktop passes at launch. It isn't usable on fleets whose `policyHelper` supplies managed settings.